**Consulting while every child slot is taken**

Suppose a coordinator agent has as many specialists running as the limit on concurrent child threads allows, and it then wants a more capable model's opinion. In Claude Managed Agents, under the `managed-agents-2026-04-01` beta header, that consultation can go ahead. Although each consultation gets a thread of its own, the thread is not subject to the concurrency bound that applies to child threads. This exemption is specific to advisor threads, created from the roster's `{"type": "advisor", "model": ...}` entry.